Yusuf's retail analytics team uses Claude Platform on AWS. A friend sent him a command for looking up a skill revision that uses a bearer token and api.anthropic.com, but what Yusuf has is a set of AWS credentials.

On Claude Platform on AWS, the Get Skill Version request goes to a regional host and is signed with SigV4:

```bash
curl https://aws-external-anthropic.$AWS_REGION.api.aws/v1/skills/$SKILL_ID/versions/$VERSION \
    -H 'anthropic-version: 2026-10-21' \
    --aws-sigv4 "aws:amz:$AWS_REGION:aws-external-anthropic" \
    --user "$AWS_ACCESS_KEY_ID:$AWS_SECRET_ACCESS_KEY" \
    -H "x-amz-security-token: $AWS_SESSION_TOKEN" \
    -H "anthropic-workspace-id: $ANTHROPIC_AWS_WORKSPACE_ID"
```

The region appears twice, in the hostname and in the `--aws-sigv4` value. The access key ID and secret go in `--user`, the session token goes in the `x-amz-security-token` header, and the workspace ID goes in `anthropic-workspace-id`. Yusuf sets `SKILL_ID` to the skill's identifier and `VERSION` to the version he wants.